The AWS Agents plugin, found in the Claude plugin marketplace, includes skills for giving agents access to tools and for coordinating several agents. Tools are connected via Gateway and MCP, the two routes its listing names. For coordination, the listing cites multi-agent and A2A orchestration. Both groups of skills sit within a plugin meant for building, deploying and operating AI agents on AWS, which also scaffolds agents with Amazon Bedrock AgentCore.